A company that wants Claude running on AWS has four routes, as Anthropic lays them out. Two are for building: Claude Platform on AWS and Claude on Amazon Bedrock. A third is rolling out Claude Enterprise in AWS Marketplace, and the fourth is deploying Claude Desktop on Amazon Bedrock. Anthropic walks through all four in its on-demand webinar, titled "Enterprise Transformation with Claude on AWS: Paths to Production".